Marcus facilitates a Model Context Protocol (MCP) discussion group that gathers use cases and ships no code. He sees neighboring groups posting status documents every quarter and worries that he has missed several deadlines.

His group is an Interest Group, the MCP group type for discussion and knowledge-sharing. Under SEP-2149, the MCP Group Governance and Charter Template (Final, created 2025-01-15), Interest Groups have no formal reporting requirements. The quarterly updates he noticed are an obligation of Working Groups, which produce concrete deliverables such as SEPs, implementations and code. What an Interest Group should do is keep its charter and its member list current. Marcus can skip the status report and instead check that both still describe the group accurately. Because SEP-2149 is a historical record of the accepted design, post-finalization changes are not shown in it.